After marking up a services agreement in Word, a commercial lawyer still owes the client a note on what changed, and she dreads explaining the whole deal again to write it. With Claude for Microsoft 365, she does not have to. Anthropic's legal industry guide says context carries across the suite, so a redline drafted in Word can be turned into a client update without rebuilding anything. The guide describes this form of Claude as best for in-place drafting, redlining and comparison across Microsoft 365, for all legal staff. She might begin with the guide's sample request, "Redline this MSA against our playbook and produce a deviation summary," where MSA means master services agreement, and then ask for the client update from that same work.